A startup making a houseplant care service runs a backend and is now adding an iPhone app that will call Claude straight from the phone. Its lead engineer assumes that an API key is the only way to prove who is calling, and doesn't want one inside an app that anyone can install.

Claude Platform's Authentication documentation compares four methods: API keys, CLI sign-in, Workload Identity Federation and App Attest. App Attest is the one that authenticates iOS and macOS apps calling the Claude API directly from the device. Each installation proves through Apple's App Attest service that it is a genuine, unmodified build, then receives an access token that expires after 1 hour. No API key ships in the app.

It works only for requests to `api.anthropic.com`, on a physical device, through the Claude for Foundation Models Swift package. That package is in beta and requires the OS 27 betas.